After a dream fails in Claude Managed Agents, its output store stays behind with partial contents, and a developer may want to inspect or delete it through the Memory Stores API. That cleanup is not a dream call, so `dreaming-2026-04-21` is not its header, and it is not a session call, so `managed-agents-2026-04-01` is not its header either. Operations on memory stores have a third value, `agent-memory-2026-07-22`. Dreams are the research preview jobs that reorganize an agent's memory using past transcripts.